**Questions to answer before asking for fast mode**

Before requesting fast mode for an agent in self-hosted Claude Managed Agents, answer two questions. Does your server accept fast mode for this model? If not, the agent can't be saved, and you see `fast speed not supported for model`. Does your inference provider actually serve this model in fast mode? If not, the problem can show up later as failed turns, even though the agent was saved. Only when both answers are yes should the agent set `speed` (`Speed` in C# and Go) to `"fast"`; otherwise leave the field out.